**Can I manage Claude Code permission rules from inside VS Code?**

Yes, since Claude Code 2.1.269, which gave the VS Code extension a Permission rules dialog. The dialog lists permission rules and lets you add or remove them in user, project and local settings. Some rules can't be changed from it: startup-option rules, session-only rules and managed rules stay read-only. In practice, a rule stored in your local settings can be removed through the dialog, but a rule that came from a startup option, one that applies only to the session, or one that is managed cannot.